**Is Claude Managed Agents generally available yet, and can I use it outside the Claude API?**

I'm scoping a project and my team mostly buys through cloud providers. Is Managed Agents still a beta, and where does it run?

**Answer:** Claude Managed Agents is still a beta feature. Its beta header value is `managed-agents-2026-04-01`.

You aren't limited to the first-party API. Managed Agents is offered on four platforms, and its status is beta on every one of them:

- Claude API
- Amazon Bedrock
- Claude Platform on AWS
- Claude Models on Google Cloud (Anthropic managed)

Your team can therefore reach it through AWS or Google Cloud as well as directly, but choosing a cloud platform doesn't get you a generally available version.